The one-hour system prompt cache pattern in the Claude API TypeScript SDK combines manual cache control with an explicit time-to-live (TTL). `system` is passed as an array holding a text block, and that block carries `cache_control` with `type: "ephemeral"` and `ttl: "1h"`. Without the `ttl` field the entry would get the default 5 minutes.

```typescript
const response = await client.messages.create({
  model: "claude-opus-5-6",
  max_tokens: 16000,
  system: [
    {
      type: "text",
      text: "You are an expert on this large document...",
      cache_control: { type: "ephemeral", ttl: "1h" },
    },
  ],
  messages: [{ role: "user", content: "Summarize the key points" }],
});
```